**Our company is on Claude's Team plan. Can I send a client outside the company a link to a deck Claude made?**

Only if External sharing has been turned on. A Claude artifact, meaning a deck, document, design, or anything else Claude makes for you, is visible only to you until you share it. On Team and Enterprise plans, shared links stay inside your organization unless an Owner or Primary Owner enables External sharing in Organization settings > Artifacts. If nobody in one of those roles has done so, your client's access depends on that change being made. Individual plans differ: on Free, Pro and Max, you can share an artifact with anyone who has the link.